**Our connector doesn't collect user data, it just talks to our backend. So we can skip the privacy policy, right?**

You still need one. Under the Anthropic Software Directory Policy, the requirement is triggered when Software either collects user data or connects to a remote service. Calling your backend meets the second condition.

As the developer, you must provide a clear, accessible privacy policy link that explains data collection, usage, and retention. You have two related duties. First, give Anthropic links to all privacy policies that apply to your Software. Second, make sure those policies are presented to users as required by law. This applies to any kind of Software listed in Anthropic's Directories, including MCP servers, Skill folders, plugins, and apps.